Dynamic workflows, the Claude Managed Agents (beta) feature that lets an agent write a program to run many agents, places a requirement on your tools. Each execution of such a program is a workflow run, and each agent in it works in a session thread. A run can create more than one thread for the same piece of work. Both threads may then make the same call, so the tools your agents call should be safe to call twice.